Multiplying by about 1.3 is the quick adjustment for token counts when an application migrates from Claude Haiku 4.5 to Claude Haiku 5.5. A routing prompt that counted as 2,000 tokens before the move comes to around 2,600 afterward, even though not a word has changed. The cause is tokenization: Claude Haiku 5.5 adopts the newer tokenizer used by Claude 4.7 and later models, which counts approximately 30 percent more tokens than Claude Haiku 4.5 does.